**Q: When our Inference hooks server blocks a request, does Anthropic keep any trace of it, or do our own logs hold the only evidence?**

Anthropic records it too. Inference hooks (Claude Enterprise organizations only) send governed requests to your AI security server for an allow or deny verdict, and every denial produces a compliance activity named `inference_hooks_request_denied` in the Activity Feed. That activity carries the `reference_id` your server returned with the verdict, which ties the feed entry to the decision your system made.

The circuit breaker affects what the feed shows. After sustained webhook failures trip it, Anthropic stops contacting your server and records no per-request Inference hooks activities, so an `inference_hooks_circuit_breaker_tripped` activity is the feed's only record of that window.